**When a figure or table stays blank in Claude Science**

A figure, table, or other preview that won't open or shows nothing in Claude Science (beta) may point to a connection block. Your security software, VPN, or network could be cutting off the domain through which Claude displays previews. Switching to a different network is one thing to try. The other is a request to your IT team, and the domain they need to allow is `*.claudeusercontent.com`.